When a project ends, an architecture firm's offboarding job removes the resources it created for Claude in Slack. One `DELETE` returns `503`, the retry returns `404`, and the job pages the on-call developer.

For the Claude Tag API (beta, available to Claude Enterprise organizations only), that sequence means the resource is already gone. A `503` doesn't reveal whether the change was stored, and the later `404` settles it, so the job can mark the removal as done.

Credentials in a Claude Tag Bundle need one more step. A credential's ID changes when a person replaces its secret in claude.ai, so the `404` might only reflect an outdated ID. Before closing the task, the job should list the Bundle's credentials and check for one with the same name and hosts.